**`ttlMs` and `pollIntervalMs` in Claude Code MCP tasks**

`ttlMs` and `pollIntervalMs` are the two timing fields of an MCP task, the handle that a Model Context Protocol (MCP) server returns to Claude Code for a job it reports on later. Both are measured in milliseconds. The first says how long the server keeps the task, and the second requests a spacing between status checks. A server sets them in its `tools/call` answer and again in its `tasks/get` responses.

```json
{
  "resultType": "task",
  "taskId": "build-7f3a9c2e",
  "status": "working",
  "createdAt": "2026-10-22T14:03:07Z",
  "lastUpdatedAt": "2026-10-22T14:03:07Z",
  "ttlMs": 5400000,
  "pollIntervalMs": 10000
}
```